**Worked example: swapping a tag on a Claude project that is already full**

A Claude Enterprise organization with access to the project tags beta has a project with values for 16 tag keys. One of those keys is archived, but archived keys still count, so the project sits at the maximum of 16. An admin wants to add `region` and no longer needs `pilot`.

*First attempt.* Adding `region` alone would produce 17 values, which is over the limit. The Admin API's Update Project Tags endpoint applies the limit to the result of a request, so the admin removes and adds together:

```bash
curl https://api.anthropic.com/v1/organizations/apps/projects/$CLAUDE_PROJECT_ID/tags \
    -H 'Content-Type: application/json' \
    -H 'anthropic-version: 2026-10-21' \
    -H 'anthropic-beta: ce-project-tags-2026-10-09' \
    -H "Authorization: Bearer $ANTHROPIC_API_KEY" \
    -d '{
          "tags": {
            "pilot": null,
            "region": "north"
          }
        }'
```

The count works out: 16 − 1 + 1 = 16.

*An error about the value.* The call returns HTTP 400 with error code `tag_value_not_on_list`. The `region` key accepts only its active listed values, or the value the project already has, and `north` is neither. The remedy is to add `north` to the key's list first. Had `north` been listed but archived, it would have needed to be made active again in claude.ai's settings.

*Second attempt.* With `north` on the list, the same command returns HTTP 200 and a `BetaProjectTags` object. It has three fields: `claude_project_id`, `tags` (the project's tags as a map of keys to values) and `type`, which is `"project_tags"`. The `tags` map now includes `"region": "north"` and no longer has `pilot`.